**I figured `web_search_20250305` trims results down to the relevant bits before Claude reads them. Doesn't it?**

No, that version does no such trimming. `web_search_20250305` is the basic version of Claude's web search tool, and every search result it retrieves is loaded into the context window, even when much of the content has nothing to do with the request.

The behavior you're picturing is called dynamic filtering: Claude writes and runs code that filters the results so only relevant content reaches the context window. It starts with `web_search_20260209` and is available with Claude 4.6 and later models and Claude Mythos Preview. On Claude Models on Google Cloud (Google managed), basic `web_search_20250305` is the only version offered, so unfiltered results are what you get there.